An operations lead at a design studio keeps an inventory of everything the team connects to Claude. A colleague has asked to bring in the studio's meeting records from Otter.ai, and the lead wants to write down the exact names of what would be added.

The answer is on the Otter.ai listing in the Claude marketplace, which presents Otter's MCP Server, the integration with Otter.ai's meeting intelligence platform. The server offers three tools:

- `get_user_info`
- `search`
- `fetch`

The lead can copy those three names, `get_user_info`, `search` and `fetch`, into the inventory as the listed set. For a note on purpose, the listing describes the server as a whole: it provides tools to find meetings by date, participants or topics, and to access full transcripts, summaries and action items. The colleague adds it with the listing's "Add to Claude" button.